The verification step for an Enterprise Frontier Safeguards (EFS) whole-application setup on Claude Platform, where one user profile covers an entire application, consists of sending test requests and then inspecting your bucket. Run it after the user profile is approved and before real traffic begins. The thing to check is that new objects appear in the bucket.